Workloads on the Claude API that are mostly routine with occasional hard cases can run on a cheaper driver model that consults for help, provided a cheap signal decides when to consult; otherwise the driver must recognize difficult cases unaided. That pattern is the advisor tool. A different shape, a single self-contained step producing bulky intermediates that the deciding model does not need in order to judge well, is best handed off, perhaps to a cheaper model, as a subagent.